**We're small now but expect many more Agent Skills for Claude next year. What housekeeping should start today?**

Start two habits. First, adopt naming conventions for Skills that are consistent across the whole organization, so that teams don't each invent their own. Second, maintain an internal registry, which is a catalog your organization keeps with one entry per Skill. Each entry should have five fields:

- **Purpose:** the workflow that the Skill supports
- **Owner:** the team or individual responsible for maintenance
- **Version:** the version currently deployed
- **Dependencies:** required MCP servers, packages or external services
- **Evaluation status:** the date and results of the last evaluation

Add the entry as part of deployment, when the Skill is uploaded through the Skills API.